Exact values leave little to interpretation. A landing page prompt can call for a square, angular sans-serif with wide letter spacing, a 4px corner radius, and flat buttons whose hover changes use `transition: all 160ms ease out`. It can order the sections as hero, benefit grid, ingredients, and CTA, then list the permitted hex colors and the overall visual direction. This technique, specifying a concrete alternative, is one reliable way to replace the default frontend style of Claude Opus 4.8, which follows explicit specs precisely.